A configuration that gets better with use is what the README of Anthropic's Employment Counsel Plugin promises for in-house employment lawyers: the stored settings are not fixed at setup. The README calls this configuration the practice profile. For `employment-legal`, one of the plugins in the claude-for-legal GitHub repository, that profile is the file `~/.claude/plugins/config/claude-for-legal/employment-legal/CLAUDE.md`.